**Q: Where does Claude run? Own app only, or inside other software too?**

Both. Claude can be used on the web, on desktop or on your phone, and Anthropic's product overview lists three more ways to reach it from within apps you already use. Claude in Chrome puts Claude inside the Chrome browser, available wherever you browse. Claude for Microsoft 365 places it inside the Microsoft 365 apps. Claude Tag brings it into Slack, where you tag Claude to have it do work; that option is available on Team and Enterprise plans. The desktop app is optional, but it adds something web and mobile can't reach: the folders and applications on your own computer.